**Q: How should I word eval questions for my MCP server so the model can't just paste a phrase into the search tool and get the answer?**

Leave the target content's specific keywords out of the question. The MCP Server Evaluation Guide in Anthropic's mcp-builder skill says questions must not be solvable with straightforward keyword search, and it recommends synonyms, related concepts or paraphrases in place of the exact terms. The question should also force a longer path to the answer: the LLM runs multiple searches, analyzes multiple related items, extracts context from them, and only then derives the answer.